After a `pause_turn`, the request that picks the work back up does not start with a fresh web fetch allowance in the Claude Messages API. Neither does a request whose last message contains nothing but `tool_result` blocks, because both continue the same turn. Earlier fetches go uncounted only if Claude made them from code execution through dynamic filtering. A resumption token (Resumable Messages, beta) is the other exception, since each resumed request is then limited separately. The parameter being counted against is `max_uses`.